**Q: Odd one: my deny rule on `Write(docs/**)` gets flagged under the Claude Code banner, but an allow rule with the same `Write(path)` shape doesn't. Is the allow rule fine, then?**

The missing row doesn't mean it works. Claude Code never consults a path rule on `Write`, `NotebookEdit`, `MultiEdit`, or `Glob`, because file permissions are checked against `Edit` and `Read` rules only. In an interactive session, a deny or ask rule of this shape shows as a row below the startup banner:

```text
⚠ Deny rule Write(docs/**) never matches · use Edit(docs/**)
```

An allow rule of the same shape gets no row, and the full warning goes to the debug log. Change your `Write(path)` allow rule to `Edit(path)` as well. Before v2.1.305, an interactive session printed the full warning on stderr.